**What comes back after I change a plugin's install preference?**

*I'm defining types for Claude Enterprise Plugins API responses and assumed the usual `id` and `created_by`.*

Leave both out. A `plugin_installation_setting` looks like this:

```json
{
  "type": "plugin_installation_setting",
  "plugin_id": "plugin_01Hq3vX8kZcN2mB7pR4tY9wL",
  "target": { "type": "rbac_group", "rbac_group_id": "rbac_group_01F3xQqQzXyWvUtSrQpOnMlK" },
  "installation_preference": "available",
  "created_at": "2026-09-02T10:00:00Z",
  "updated_at": "2026-09-02T10:00:00Z"
}
```

The pair `(plugin_id, target)` addresses the setting, so it has no `id`, and no actor is recorded on it. To learn who made a change, read the `plugin_installation_preference_updated` event on the Activity Feed. The timestamps above belong to the setting. The change doesn't alter the plugin's own `updated_at`, so watching that field won't reveal access changes.